**The `/effort` command in Claude Code**

`/effort` changes the effort level, the setting that controls how much Claude reasons, and it has three forms. Run without arguments, it opens an interactive slider. Followed by a level name, it sets that level directly. Followed by `auto`, it clears the level you saved for the active model.

```text
/effort
/effort high
/effort auto
```